After her weather helper answers a request, Mei, a developer at a sailing club, forwards its reply to Claude exactly as it arrived. She assumed both sides describe text and pictures in the same way.

They do not. The Model Context Protocol (MCP) and the Anthropic Messages API use different content blocks, so an MCP client has to convert a tool result before sending it. The MCP client tutorial for TypeScript (TypeScript MCP SDK 2.0.0 or higher) does this in `toolResultContent`, a function placed above the `MCPClient` class:

```typescript
function toolResultContent(
  result: CallToolResult,
): Array<Anthropic.TextBlockParam | Anthropic.ImageBlockParam> {
  let content: Array<Anthropic.TextBlockParam | Anthropic.ImageBlockParam> = [];
  for (const block of result.content) {
    // convert each kind of block and push it onto content
  }
  return content;
}
```

`CallToolResult` is imported from `@modelcontextprotocol/client`. The function returns only Anthropic text and image blocks, and Mei uses that array as the `content` of the `tool_result` she sends to `claude-haiku-5-5`.